**Claude Opus 4.6, adaptive thinking and fast mode in the Python SDK**

Claude Opus 4.6 was released in the Anthropic Python SDK with version 0.78.0 on 2026-02-05. That same version added adaptive thinking, along with other features. Fast mode was a separate step: version 0.79.0, published two days later on 2026-02-07, enabled fast mode for `claude-opus-4-6`. Version 0.78.0 thus covers the model and adaptive thinking, but not fast mode.